While reviewing the code of a beekeeping advice chat, a developer looks for the branch that handles Claude declining a question and finds none. The app calls the Messages API through the SDK's thread helper, which manages message threads: a beta feature (header `message-threads-2026-08-12` on every request) that keeps the conversation on the server so that later requests send only new messages.

The branch is missing because the helper covers the case. A response with `stop_reason: "refusal"` should not be continued. The right move is a new thread that leaves out or rephrases the turn that led to the refusal, and the helper starts that new thread by itself.

If the developer later replaces the helper with a hand-written loop, the loop must check `stop_reason` and, after a refusal, send `"thread": {"type": "create"}` with the edited conversation in place of a continue request.